Python workers get the longer shutdown window in self-hosted Claude Managed Agents (beta): 210 seconds, against 60 for other workers. Both figures are far above the 10 seconds that Docker waits by default before SIGKILL, and they leave room to end a tool call and upload memory store changes. Under an orchestrator, the figure goes into the termination grace period. With plain Docker, it goes on `docker run` as the value of `--stop-timeout`.

```bash
docker run --stop-timeout 210 <python-worker-image>
```